Ten tools share the prefix `get_insights_` in one fundraising plugin that can be added to Claude. Five of them are `get_insights_performance`, `get_insights_retention`, `get_insights_timeseries`, `get_insights_url` and `get_insights_utm`. The other five are `get_insights_agentic_giving`, `get_insights_breakdown`, `get_insights_day_time`, `get_insights_elements` and `get_insights_fundraisers`. These insights tools come with Fundraise Up for Organizations, which appears in the plugins section of the Claude marketplace.